Wedding planners send their run-of-day schedules as .docx files and their guest counts as .xlsx sheets, and an event coordination app needs Claude to summarize them. The `document` content block in the Claude Messages API takes PDFs and plain text, and it doesn't support formats such as .docx and .xlsx. The app converts each file to plain text itself, then includes that text directly in the message. With the Python SDK, it reads the converted file and interpolates the string into a `text` block together with the instruction:

```python
client = anthropic.Anthropic()

with open("document.txt") as f:
    text_content = f.read()

response = client.messages.create(
    model="claude-opus-5-6",
    max_tokens=1024,
    messages=[
        {
            "role": "user",
            "content": [
                {
                    "type": "text",
                    "text": f"Here's the schedule:\n\n{text_content}\n\nPlease summarize it.",
                }
            ],
        }
    ],
)
```

A .docx file that contains images is handled differently: it is converted to PDF first and sent through Claude's PDF support.